# Forum thread: "Can we avoid any gap in Access Transparency records?"

**Original post.** We offer Enterprise Frontier Safeguards (EFS) to our customers on Claude Platform. Our busiest workspace has served traffic for a year. If we turn on EFS there, is the Access Transparency record complete from that moment?

**Accepted answer.** No. Access Transparency, the Compliance API record of access to your data by Anthropic personnel, has two separate gaps, and only one is avoidable. The rules are identical on Claude Platform on AWS and Claude Models on Google Cloud (Anthropic managed).

*The lasting gap* affects workspaces that already carry traffic. Requests that arrive soon after Access Transparency turns on can remain uncovered for their whole retention period. Moving the traffic to a new workspace avoids this.

*The startup delay* affects every workspace. One created with EFS on has Access Transparency on ahead of its first request, yet recording may take up to 2 hours to begin, and access during that window might go unrecorded.

**Follow-up.** Would the new workspace give our other workspaces records too?

**Reply.** It wouldn't. Access Transparency turns on permanently and per workspace. The others get nothing unless your entire organization already has it on.

**Follow-up.** Suppose we accept the lasting gap. Can we reuse the workspace?

**Reply.** That depends on what kind it is:

- On Legacy zero data retention (Legacy ZDR), EFS can't be turned on, so you need a new workspace regardless.
- The Default Workspace is excluded from the steps for existing workspaces.
- A workspace linked to one customer follows the rules for linked workspaces.
- Any other existing workspace can have EFS turned on.